Every night, a car-rental company's reporting job downloads the day's agent conversations. An analyst asks for a new column that counts the text fragments in which each reply arrived. The developer pages through `GET /v1/sessions/{session_id}/events` and finds no fragments at all.

Nothing is broken. In Claude Managed Agents (beta), those fragments are event deltas: an `event_start` announces an upcoming event, and `event_delta` events carry its incremental text. Both types exist only on the live stream. The session's event history never returns them, and neither does the history of any session thread. Deltas that a client missed cannot be requested again.

A fragment count has to be taken while the reply streams, by an open connection that opted in with `event_deltas[]`. Such a count is approximate, because the server might shed deltas under load.